A school district's developer has opened a ticket asking the network team for a public DNS name for the identity provider. The reasoning: the form for the bus-routing MCP server asks for the identifier that appears in tokens, that identifier is `https://sso.example.corp:8443`, and nothing outside the district can reach it.

The ticket can be closed. For an MCP server behind an MCP tunnel in Claude Enterprise, the connector setting **Tunnel OAuth configuration** has an **Issuer** field, and Claude uses that value for validation only. Claude never connects to it, so an internal `https://` identifier works.

What matters is that the value is the issuer identifier found in the authorization server's metadata and tokens. The developer reads it from the metadata, usually at `/.well-known/oauth-authorization-server` or `/.well-known/openid-configuration`, and passes it to an Owner, knowing it can't be edited after the connector is added.